**Three repeated commands and a restart for an aging certificate**

A Kubernetes install of self-hosted Claude Managed Agents that has run for more than two years is approaching a deadline: the dispatcher's certificate expires after 825 days and has to be replaced beforehand. The work is one `openssl` command and the two `kubectl` commands that follow it, and then `kubectl -n cma rollout restart deployment/cma-dispatcher` to restart the dispatcher. You ran those first three commands once already, during the install step named "Create the sandboxes' namespace and certificate."